**Idle compaction in Claude Code**

Claude Code has a feature for long terminal (CLI) conversations that are left unattended. It is called idle compaction. Compaction means that Claude Code summarizes the conversation, and the idle form of it happens while the user is away rather than while messages are being exchanged.

The timing is set by the prompt cache, which expires after one hour. Claude Code acts before the cache runs out so that the user's next message doesn't have to reprocess all of the conversation.

Two conditions determine when this occurs. One is time: the conversation has been idle for about 54 minutes, which places the compaction just ahead of the one-hour expiry. The other is size: the conversation holds 200K tokens or more. The 54-minute figure is approximate, and the 200K-token figure is a minimum, so a conversation of exactly that size qualifies.

Since the user is not present when the summary is made, Claude Code leaves a visible record in the terminal. The line starts with "Compacted while idle", and in full it reads:

```
Compacted while idle, before the prompt cache expired
```

A user who comes back to a long session and finds this line knows that Claude Code summarized the conversation during the break and did so before the cache ran out.